**Does canceling our subscription disconnect the bucket?**

*We're on Claude Models on Google Cloud (Anthropic managed) and shutting the project down. I assume that deleting it, or canceling the subscription, unhooks our storage bucket automatically?*

That assumption is wrong. With Enterprise Frontier Safeguards (EFS, in beta), a workspace stays attached to its customer-owned bucket, the bucket in your cloud account that holds its Sealed Safety Data, even after you cancel the subscription or delete the project. Finish the full procedure for leaving the bucket before you do either one. Take each workspace off the bucket, confirm with test requests that new objects have stopped arriving, stop pipelines from applying the setup file, get your Anthropic account team's confirmation, and remove Anthropic's grants. Cancel or delete only after that.